# Naming MCP tools in Claude Code permission rules

Claude Code permission rules pre-approve, deny, or require approval for specific actions. Tools supplied by an MCP (Model Context Protocol) server are addressed through names built from a prefix, the server, and the tool, joined by double underscores.

The pattern `mcp__<server>__*` selects everything a server offers, and the full name `mcp__<server>__<tool>` selects a single tool. With a server called `puppeteer`, both `mcp__puppeteer` and `mcp__puppeteer__*` cover the whole server, whereas `mcp__puppeteer__puppeteer_navigate` covers only the `puppeteer_navigate` tool.

The `<server>` portion must be spelled as it appears inside that server's tool names, which can differ from the name you configured:

| Situation | Example server | Rule |
| :- | :- | :- |
| Name has characters such as `.` or spaces | `my.server` | `mcp__my_server__*` |
| Server comes from a plugin | `database-tools` in `my-plugin` | `mcp__plugin_my-plugin_database-tools__*` |
| Name contains `__` or ends in `_` | `reports__v2` | `mcp__reports__v2__*` |

In the first row, the special characters turn into `_`. The second row uses the plugin-scoped form, which places the plugin's name ahead of the server's. The third row requires the wildcard together with the complete name. Written as allow rules, `mcp__reports__v2` and `mcp__reports` both fail to match the tools of `reports__v2`, since Claude Code interprets each one as referring to a server called `reports`.

Tools from claude.ai connectors that Claude Code fetches itself have their own naming form, `mcp__claude_ai_<server>__<tool>`.